Lena keeps a calendar reminder to recheck a list of domain names every month. Her theater company's firewall permits outgoing traffic by name, and she worries that the connection between Claude and the seat-inventory tools will someday need a name she never entered.

For an MCP tunnel in Claude Enterprise, a network that filters by hostname should allow the hostnames that the deployment uses, and Anthropic gives notice before it adds one. If her firewall accepts wildcards, she can replace the two tunnel client entries, `elm.relay.anthropic.com` and `maple.relay.anthropic.com`, with one:

```
*.relay.anthropic.com
```

An added hostname under that wildcard then needs no firewall change. The wildcard stands in only for those two names, so other destinations, such as `api.anthropic.com` for the setup component, keep their own entries.